**The four ways an advisor consultation ends**

In Claude Managed Agents (beta), an agent's primary thread can consult an advisor model in the middle of a turn. Every consultation runs as a platform-spawned thread named `anthropic.advisor`. These threads are not counted against the session's limit of 25 child threads, so a consultation takes no slot away from subagents.

*Completion.* The advice reaches the primary thread as an `agent.thread_message_received` event, and the advisor thread terminates itself. Delivery is not guaranteed to come before that thread's idle and terminated events.

*Failure.* A consultation that fails does not fail the agent's turn. The agent is given a generic notice and proceeds without the advice.

*Targeted interruption.* A `user.interrupt` that carries the advisor thread's `session_thread_id` abandons that consultation only. The effect on the agent is the same as for a failure: a generic notice, then the turn goes on. Naming a thread that has already terminated returns a 400.

*Session-level interruption.* A `user.interrupt` sent without `session_thread_id` halts the session as usual, which means every thread and the primary one with them. The advisor thread is terminated and delivers no advice.

| Ending | Advice delivered | Agent's turn |
|---|---|---|
| Completion | Yes | Continues |
| Failure | No | Continues after a generic notice |
| Interrupt naming the advisor thread | No | Continues after a generic notice |
| Session-level interrupt | No | Halts |

Consider an agent that is building a backend feature while a consultation runs longer than the user wants to wait. The targeted interrupt lets the build continue, whereas the session-level one stops the build as well.